# Troubleshooting errors in a browser toolset driver

These entries apply to subclasses of `BetaAbstractBrowserToolset20260801`, the beta browser toolset class in Anthropic's Python and TypeScript SDKs. The subclass is the driver that operates a browser, and members are the operations it offers Claude.

**The run halts and an exception lands in my code.** `ToolsetUsageError` behaves this way. Claude is shown nothing, and neither the tool runner (the SDK's agentic loop) nor `tool_result` (`toolResult` in TypeScript) catches it. Check four causes: a configuration error, misuse of the SDK during a call, a call made after `close`, and an exception from the state report method `_browser_state` (`browserState`). In that last case, any exception has this effect, `ToolError` included.

**Claude got an error starting with a class name.** A member let an ordinary exception escape. Exceptions other than `ToolError` and `ToolsetUsageError` become error results written as `ClassName: message` in Python or `Error: message` in TypeScript, and the run carries on. A `ToolError` also lets the run continue, with its message as the error result.

**A local file path showed up in what Claude read.** The SDK does not hide paths in a member's error text. Catch exceptions inside your members, then raise `ToolError` (throw it in TypeScript) with wording of your own that omits the path. Apply the same care in your URL policy, file policy and `confirm` callable, whose `ToolError` text is passed along unchanged. Paths also survive in action return lines, failed download errors and dismissed dialog messages.

**Claude called a member I never wrote.** Members you do not override go to the API as disabled, and a call to one returns an error without ending the run. Check whether your class overrides `execute`, because that changes which members are sent as disabled.